**Field guide: how each Claude model treats a thinking budget**

Extended thinking sets a fixed `budget_tokens` through thinking type `"enabled"`. The entries below record whether a model takes it, whether adaptive thinking and effort are available, and what the `interleaved-thinking-2025-05-14` beta does for thinking between tool calls.

**Claude Mythos Preview** accepts extended thinking, adaptive thinking and effort. Its entry in the model support table is a plain yes, without the deprecation mark that the two 4.6 models carry.

**Claude Opus 4.6** still takes a budget, though that use is deprecated. Adaptive thinking and effort are supported. The beta does nothing here, so thinking between tool calls requires adaptive thinking.

**Claude Sonnet 4.6** matches Opus 4.6 on support: deprecated extended thinking, plus adaptive thinking and effort. It differs on the beta, which does interleave. That use is deprecated as well, and adaptive thinking is the replacement.

**Claude Opus 4.5** has no adaptive thinking. It takes a budget, accepts effort alongside that budget, and interleaves with the beta.

**Claude Haiku 4.5** has neither adaptive thinking nor effort, which leaves the budget. It interleaves with the beta.

**Claude Sonnet 4.5, Claude Opus 4.1, Claude Opus 4 and Claude Sonnet 4** offer extended thinking and no other thinking type, on the platforms that still serve them. All four interleave when the beta is sent.

Two pairs are easy to confuse. Opus 4.5 and Haiku 4.5 part ways on effort, while Opus 4.6 and Sonnet 4.6 part ways on the beta.